**Which ID goes in the confirmation? I tried the `toolu_` one for a paused call in Claude Managed Agents.**

Use the event ID instead. To approve or reject a paused call, your client sends a `user.tool_confirmation` event, and its `tool_use_id` holds the `sevt_...` ID of the event that triggered the pause: an `agent.tool_use`, `agent.mcp_tool_use` or `agent.custom_tool_use` event. Set `result` to `"allow"` or `"deny"`; a denial can also carry an optional `deny_message` for the agent.

```json
{ "type": "user.tool_confirmation", "tool_use_id": "sevt_abc123", "result": "allow" }
{ "type": "user.tool_confirmation", "tool_use_id": "sevt_def456", "result": "deny", "deny_message": "Read .env.example instead" }
```

The same event answers `always_ask` pauses and calls that pause under the `auto` policy, and several confirmations can travel in one `events` request.